**Decision guide: does the Trustfull connector for Claude fit a fraud team's work?**

Four questions show how the Trustfull connector, listed on the Claude marketplace, relates to a given team.

**Which identifiers does the team handle?** Trustfull is a fraud intelligence platform whose signals come from email addresses, IP addresses and phone numbers. It uses those signals to help organizations detect and investigate fraud, so a team whose cases involve these identifiers is working with the inputs that Trustfull draws on.

**Where does the team's fraud work take place?** By the account of Trustfull's marketplace listing, fraud teams use its intelligence for payments, merchant risk, account creation, account takeover and investigations that are ongoing. A team can compare its own caseload with those five areas.

**Which tools will Claude have?** The connector provides five. Three have names that begin with `score`, one for each identifier type: `score_phone`, `score_email` and `score_ip`. The remaining two are catalog tools, `get_reason_codes_catalog` and `get_product_fields_catalog`.

**Is a custom risk model configured?** The answer determines whether one capability applies. With a custom risk model in place, Claude can retrieve its rules and run Trustfull's results against them. The outcome has two parts: an assessment of the risk, and an indication of the rules that were triggered. Trustfull describes this rule-based assessment for cases where such a model has been configured.